A private claude.ai project in the new projects experience can be limited to registered trusted devices from the moment it is created, which makes the project tag endpoints (beta) return `404` for its tags. This can happen when it was created on a trusted device while a certain organization setting was on, and turning that setting off afterward doesn't lift the protection. The setting is Require trusted devices, located at Organization settings, Capabilities, Remote sessions.